**Q: I'm new here and inherited our Claude API setup. How do I check whether we have the feature that logs when Anthropic employees view our data? And if we don't, how do we get it?**

The feature is called Access Transparency, and both questions go to the same place: your Anthropic account representative. They are the contact for finding out whether it is enabled for your organization and for requesting it.

Access Transparency is available to eligible customers, so your contract terms are also worth checking for eligibility. When it is enabled, each human view of your covered content by an Anthropic employee writes an `anthropic_access` activity to your Compliance API Activity Feed. You can't turn it off in the Claude Console or through the API.